A tutoring company streams progress reports to parents on demand through the Python SDK with `claude-opus-5-6`. At term's end it wants thousands of those reports produced in bulk, and the developer plans to paste the same continue-after-pause logic into the bulk job.

That logic relies on Resumable Messages, a beta with the header `resumption-2026-10-08`. The Message Batches API and the SDK are two features with special rules under it, so code written for one path needs review before it is reused on the other.

One SDK behavior shows why. A raw stream doesn't fill `incomplete_content`; it marks the unfinished block, which stays out of `content`:

```sse
event: content_block_stop
data: {"type": "content_block_stop", "index": 1, "incomplete": true}
```

The SDK's streaming helpers move that block from `content` to `incomplete_content`. For the bulk job, the developer applies the Message Batches API rules for Resumable Messages rather than assuming the streaming flow carries over.